Seeing `Connection failed: Blocked by policy` in Claude Desktop is the expected result when testing a host restriction. An administrator triggers it on purpose by adding an SSH connection for an unlisted hostname, for example `other.example.com`, and choosing **Test connection**. The test suits a list with at least one entry, on a deployed computer whose user signs in with a Claude account. The message confirms that Desktop applied the list of approved SSH hosts, which is set in Claude Code's managed settings as `sshHostAllowlist`.